**`/mnt/memory` must be writable**

`/mnt/memory` is a directory to provide on workers that you run yourself for a self-hosted Claude Managed Agents server, if agents are to use memory. Agent memory is the feature that keeps information across sessions. The workers need write access to the directory. This step is tied to running your own workers, and it matches the setup for memory stores in self-hosted sandboxes.